Having the SDK check Claude's JSON against your schema is the benefit that decides which method to call for structured outputs, the Claude API feature that holds responses to a JSON schema. The method that validates automatically is `client.messages.parse()`, and it is recommended over calling `messages.create()` directly. You may see `output_format` passed to `.parse()`, since some SDK methods accept it for convenience. At the API level the canonical parameter is `output_config.format`, so a `messages.create()` call is written with:

```
output_config: {format: {...}}
```